An architecture firm is automating cost center labels for claude.ai projects. Several partners keep their projects private, and the developer has drafted an email asking each to apply the labels by hand, assuming a script can't touch them.

The script can. An Enterprise Admin API key reaches further than a person does: it reads and sets project tags on private projects too. Project tags are the labels, such as `cost_code` set to `CC-4410`, by which Claude Enterprise reports group usage and cost.

The organization's primary owner creates the key in claude.ai, with `read:project_tags` for `GET` requests and `write:project_tags` for `POST` requests. The script still needs each project's ID. The Admin API for project tags is in beta, and requests for some projects, such as those protected with trusted devices, return a `404` error.